**The built-in document Skills don't know anything about our company's processes. What's the route for adding that knowledge to Claude?**

Write a custom Skill. Custom Skills are Agent Skills that you author, and their purpose is to package domain expertise and organizational knowledge, such as your release procedure or house style. There are three places to work with them. You can create them in Claude Code, upload them through the Skills API, or add them in claude.ai settings. Anthropic's Agent Skills Cookbook shows how to create your own Skills. Once a custom Skill is available in your environment, Claude uses it automatically when it is relevant to a request.